**Q: In Foundry we named our own deployments. How do I get self-hosted Claude Managed Agents to call those names?**

Use `inference.model_id_overrides`. It is a map from a model ID to the exact ID that the provider expects, and with the `foundry` provider that exact ID is a deployment name. An entry in the map follows this pattern:

```yaml
<model ID>: <deployment name>
```

The setting lives only in the server's YAML settings file. It has no environment variable and no default. Besides `foundry`, it works with `bedrock` and `vertex`. The `gateway` provider has its own required map, `inference.gateway.model_map`, for the IDs that a model gateway expects.